**Summing input and output tokens across a prompt set**

*I want a running tally of tokens in and tokens out while trying Claude Opus 5.6 from the OpenAI Python SDK. Which parts of `usage` can I rely on?*

Rely on the three counts. Through the Claude API's OpenAI SDK compatibility layer, `prompt_tokens`, `completion_tokens` and `total_tokens` are fully supported. Here `client` is an `OpenAI` client whose `base_url` is `https://api.anthropic.com/v1/`:

```python
response = client.chat.completions.create(
    model="claude-opus-5-6",
    messages=[{"role": "user", "content": "Name three sorting algorithms."}],
)
print(response.usage.prompt_tokens)
print(response.usage.completion_tokens)
print(response.usage.total_tokens)
```

Skip the two breakdown fields. Both `prompt_tokens_details` and `completion_tokens_details` are always empty, so a tally built on them would have nothing to add up.